Nadia's parser crashed on its first run. Writing a small reporting tool for her university lab, she had assumed that asking for a Claude workspace's service accounts would return a bare list, and she tried to loop over the response directly.

The Claude API's List Service Account Workspace Members endpoint, `GET /v1/organizations/workspaces/{workspace_id}/service_accounts`, returns an object with two fields. `data` is an array of `ServiceAccountWorkspaceMember` objects, one per membership. `next_page` is a string or null: an opaque cursor for the next page, or null if no more results remain.

Nadia's fix is to iterate over `data` and to let her type for `next_page` allow null. When it holds a string, she sends it back as the `page` query parameter to get more entries. Her requests use an OAuth access token with the `org:admin` scope, as Admin API keys are not accepted.